Downloading a clip from Zoom Clips takes a different OAuth scope from getting the clip: the download endpoint uses `clips:read:download_clip`, while the get endpoint uses `clips:read:clip`. Deleting a clip, which is marked as a soft delete, uses `clips:delete:clip`. All three operations also have a form ending in `:admin`, such as `clips:read:download_clip:admin`. The Zoom plugin in Anthropic's knowledge-work-plugins repository lists these single-clip scopes in `granular-scopes.md`, its granular OAuth scopes reference.